**Q: I run Claude Desktop on a third-party cloud and heard that the option to pause session deletion is going away. Is that true?**

Yes. Anthropic's Claude changelog marked Suspend session deletion as deprecated in an entry dated November 3, 2026. The setting, whose configuration key is `sessionRetentionHold`, applies to Claude Desktop on third-party clouds, and the entry says it stops working on December 17, 2026. The cutoff matters to admins who use the setting, because the idle sessions it kept are deleted for good unless the admin acts before 12 pm PT that day. Anthropic's stated way to keep those sessions is to set all three retention periods (for chats, Cowork tasks, and Code sessions) to 3,650 days first.